**Pointing an agent at a tool server on the network**

A colleague handed Mei-Ling two web addresses for tool servers that the support team hosts, plus a token for one of them. She copied an old local-command dict that had no `type` key, swapped in a URL, and isn't sure the result is valid.

For an MCP server reached by URL, the Python Agent SDK has two shapes: `McpSSEServerConfig` and `McpHttpServerConfig`. Each requires both `type` and a `url` string. The `type` is `"sse"` for the first and `"http"` for the second. Each also accepts an optional `headers` dict of string keys and string values.

```python
tickets = {
    "type": "http",
    "url": "https://tickets.example.com/mcp",
    "headers": {"Authorization": "Bearer YOUR_TOKEN"},
}

events = {"type": "sse", "url": "https://events.example.com/sse"}
```

Leaving out `type` is permitted only in the stdio configuration, so Mei-Ling has to add it here.